Three moments call for fresh builds if your MCP tunnel stack in Claude Enterprise runs images made for a forward proxy. An upcoming upgrade is the first, because pinned digests carry over. The other two bracket a change of the forward proxy's certificate authority (CA): one build before it and one after. The work to repeat is limited to a five-step procedure, digest pinning included, titled "Add the forward proxy's CA to the images".